**Create, edit, analyze: one connector's outline**

A language proficiency quiz with 20 multiple-choice questions and automatic scoring illustrates creating a form in natural language. Summarizing recent customer feedback to find the most common feature requests illustrates reviewing and analyzing submissions. Between those two sits editing forms that already exist. These three categories are how the Claude marketplace listing for the Jotform connector organizes what users can do with it in Claude.